**The OTLP endpoint as the switch for Cowork export**

The OTLP endpoint is the URL of an organization's OpenTelemetry collector, entered by an admin in Organization settings > Cowork. It controls whether Claude Cowork exports OpenTelemetry events at all. Events are exported only when an admin has configured an endpoint, so no data flows by default. This applies to Team and Enterprise plans, where OpenTelemetry monitoring for Cowork is available.